Thirty branches of plugin content need a pre-import check before a sports league's season launch, and the developer intends to fire them all at Claude Enterprise at once, reusing a key that holds only `read:org_audit`.

Both parts of the plan collide with the rules for marketplace validation in the Plugins API. The `validate_repository` and `validate_archive` endpoints require an Enterprise Admin API key with `read:plugins` or `write:plugins`. A key limited to `read:org_audit` or `read:compliance_org_data` cannot call them.

For rate limiting, each validation counts as a read. On top of that, the two endpoints share a ceiling of 10 validations a minute for each organization, so switching from one endpoint to the other adds no capacity. The thirty checks belong in a paced queue. If the team wants a history of runs, it must log them itself, since a validation records nothing on the Activity Feed.